**Decision guide: panel or dialog when you run `/diff` in Claude Code**

The `/diff` command lets you inspect your working tree from inside Claude Code. It shows the edits Claude has made so far together with anything else you haven't committed. What opens depends on the active renderer, so the choice comes down to how you want to review.

*You want a view that keeps up while you work.* Use fullscreen rendering. There, `/diff` opens the diff panel next to the conversation, where it remains open and updates. All four of these conditions must hold:

- fullscreen rendering is active
- you are in a git repository
- the terminal is at least 110 columns wide
- Claude Code is v2.1.287 or later

*You want to look once and move on.* In the classic renderer, `/diff` opens the diff dialog above the prompt, and you close it after reading.

*You want the panel to appear without asking.* With a terminal at least 144 columns wide, it opens by itself when Claude starts editing files. If you have opened it yourself with `/diff`, later sessions bring it up at Claude's first file edit in any terminal wide enough to fit it.

*You don't want the panel at all.* Close it. It stays closed for this session and later ones until you run `/diff` again.

*You prefer the older interface.* Both the panel and the dialog are supplied by `cc-plugin-diff`, one of the mods built into Claude Code. Disable that mod in `/plugin`, and `/diff` opens Claude Code's earlier panel and diff viewer.